**Q: I remember `FORCE_HYPERLINK=false` in Claude Code actually switching links on, oddly enough. It still works that way, I take it? And does my `which` alias carry into Claude's shell?**

Both behave differently from Claude Code 2.1.314. `FORCE_HYPERLINK=false` now turns hyperlinks off instead of on, and the values `no` and `off` do the same. As for `which`, the Bash tool's shell now clears any inherited `which` alias or function. It also stops passing exported `which` and `unsetenv` functions to commands. The result is that `which` in the Bash tool's shell is the system command or the zsh builtin, and your own alias is not used.